**The wall-clock scaling formula**

The wall-clock formula turns a timed pilot into a duration for the full eval of a Claude-powered app. The pilot is a first trial run on M cases, timed end-to-end, and the full set has N cases:

```
(pilot wall-clock) × (N cases / M pilot cases)
```

A pilot of 6 cases that takes 3 minutes implies 60 minutes for 120 cases. Never replace this calculation with intuition.